**What to put in the subject line of an overdue notice**

A freelance translator, Marek, suspects that a habitually late client skims past his emails. He wonders what the subject line should say so that the debt is plain before the message is even opened.

The invoice-chase skill in Anthropic's Small Business plugin includes a sample firm reminder for a customer who pays late repeatedly. Its subject line opens with the words "Past due notice" and then gives three details in order: the invoice number, the amount owed and the number of days overdue. For its made-up customer, the line reads:

```
Past due notice: Invoice #1038 — USD 450 (47 days overdue)
```

Marek can keep that shape and swap in his own invoice number, amount and day count. The line suits the example's approach of stating the facts directly.